MCP Memory, Mnemoverse's hosted persistent memory plugin for AI agents, includes a group of room-related tools and a pair of deletion tools among its 12 tools. The four tools for rooms are:

```
memory_create_room
memory_invite_to_room
memory_join_room
memory_list_rooms
```

The two tools for deletion are:

```
memory_delete
memory_delete_domain
```

Both groups appear on the plugin's listing in the Claude marketplace on claude.com.